**Client-side fallback middleware: two streaming rules shared by all SDKs**

The client-side refusal fallback middleware (beta) exists in the Python, TypeScript, C#, Go, Java, PHP, and Ruby Claude SDKs. On streaming requests, all seven retry a refusal that has a credit token, the token that comes with the `fallback-credit-2026-07-01` beta. They also agree on a second case: a refusal with no token that arrives partway through the stream is returned to your code without a retry.